Matching an activity row to a person in List User Activity (`GET /v1/organizations/analytics/users`, Claude Enterprise plan, `read:analytics` API key) takes either the member's email address or their tagged identifier, which has the form `user_...`. These are `email_address` and `id` in the row's `user` object, whose `type` is always `user`. A row that aggregates several users, such as one produced by `group_by[]=rbac_group_id`, describes no single member, so its `user` value is null.